`auditing-a-pigment-application` belongs to the Pigment plugin for Claude, where it is marked as an execution skill. It is used when auditing, reviewing or health-checking a Pigment application. Three things are within its scope: the structured audit checklist, severity classification and the output format.